An internal auditor at a logistics firm keeps track of which of the company's safeguards relate to which standard, and which ones belong in the next review. She wants to know if the Sprinto plugin for Claude touches this linking work.

Sprinto's Claude marketplace listing says it helps authorized organization users manage audits and controls, and three of its listed tools concern controls, frameworks and audits:

```
action__ADD_CONTROL_FRAMEWORK_MAP
action__ADD_CONTROL_TO_AUDIT
action__ADD_FRAMEWORK_PRINCIPLE
```

Read by name, the first adds a mapping between a control and a framework, the second adds a control to an audit, and the third adds a framework principle. A control here is one of her safeguards, and a framework is the standard it maps to. Anthropic cannot verify that these tools will work as intended or stay unchanged.